R6 in the social studies reference of Anthropic's `k12-lesson-differentiation` skill separates what may vary across the below, at and above tiers from what may not. Four things can differ: the reading complexity of the text provided, the scaffolds on the worksheet, optional teacher-provided supports during conferring, and the extension or reflection prompt. Three things should not differ: the essential question being investigated, the historical, geographic or civic phenomenon under study, and the type of disciplinary thinking required. The rule specifically forbids downgrading the thinking type for below-level students.